**Worked Example: A Team's First Deployment with the Manufact Plugin**

A developer has added Manufact, a plugin from the Claude marketplace, to Claude. Its listing offers deployment, monitoring and management of MCP servers and MCP Apps in Manufact, "the cloud built for MCP" in the listing's words. The developer wants to deploy an MCP server and bring a colleague into the organization. The steps below pair each need with the Manufact tool whose name fits it.

1. **Find the organization.** `list_organizations` is the tool for seeing organizations, and `get_organization_stats` is the one for an organization's statistics.
2. **Deploy the server.** The tool is called simply `deploy`.
3. **Check on the deployment.** `get_deployment` addresses one deployment, and `list_deployments` addresses several.
4. **Read the logs.** A question about the build points to `get_deployment_build_logs`. A question about the running deployment points to `get_deployment_runtime_logs`.
5. **Stop it if needed.** Should the developer decide to halt the deployment, the matching tool is `stop_deployment`.
6. **Invite the colleague.** `invite_org_member` is the invitation tool.
7. **Fix a mistaken invitation.** If the wrong person was invited, `list_org_invitations` covers viewing invitations and `cancel_org_invitation` covers cancelling one.

This walkthrough touches eleven Manufact tools. Six are for deployments: `deploy`, `get_deployment`, `list_deployments`, `stop_deployment`, `get_deployment_build_logs` and `get_deployment_runtime_logs`. The other five are for organizations: `list_organizations`, `get_organization_stats`, `invite_org_member`, `list_org_invitations` and `cancel_org_invitation`.